**Moving `core.ignoreCase` so Claude Code can upload a repository**

Placing the `core.ignoreCase` line in the repository's own `.git/config`, or directly in `~/.gitconfig`, and then retrying is the remedy when that setting stops Claude Code from uploading your local repository for a cloud session or an ultrareview of a branch. The other two settings that can cause the stop, `core.attributesFile` and `attr.tree`, each have their own fix. To find the right one, look at the closing sentence of the "Not uploading this working tree" refusal, which also tells you which setting is involved and where it is set.